**Per-block checking of `oversized_image`**

`oversized_image` is evaluated block by block in a Claude Messages request, each image against its own value only. Reserve `"error"`, which rejects an image that would be resized, for images whose dimensions matter. In these two blocks from one request, the first holds a screenshot to be clicked and the second a logo, which is left at the default `"downsize"`:

```json
[
  {
    "type": "image",
    "source": { "type": "base64", "media_type": "image/png", "data": "..." },
    "transformations": { "oversized_image": "error" }
  },
  {
    "type": "image",
    "source": { "type": "base64", "media_type": "image/png", "data": "..." }
  }
]
```